Logical Consistency and Source Attribution are categories of the pitch-deck skill's Mapping Verification Checklist in Anthropic's anthropics/financial-services repository. Under Logical Consistency, included and excluded segments must be logically coherent, historical data must precede projected data chronologically, comparisons must use consistent time periods, and totals and subtotals must sum correctly. Under Source Attribution, every data point must be traceable to a source, source names and publication years must be recorded, and footnote numbers must be assigned for special notes.